`AWS_BEARER_TOKEN_BEDROCK` is the environment variable that hands a bearer token (an Amazon Bedrock API key) to an SDK client for Claude in Amazon Bedrock, the `bedrock-mantle` endpoint. It sits in the middle of the credential order. Credentials passed when the client is created come first. Without those, this variable wins over the client's AWS credential chain, which includes `AWS_ACCESS_KEY_ID`, `AWS_SECRET_ACCESS_KEY`, and `AWS_SESSION_TOKEN`.